**No GET stream and no sessions on MCP over HTTP**

A developer who expects a Model Context Protocol (MCP) server to offer a stream through HTTP GET, or to keep a protocol-level session, is thinking of Streamable HTTP as it worked before a specific change. Both features were removed in revision 2026-07-28, among the other changes that revision made to the transport. The responsibility for coping with the difference is stated for clients: they must make sure backwards compatibility is handled correctly.